A market research firm hosts its competitor-tracking agent on Amazon Bedrock, using Claude Managed Agents, which is in beta there. The agent must look up recent product launches online, and the developer has started sketching a home-made scraper after learning that the built-in lookup is missing.

The missing piece is `web_search`, the Managed Agents built-in tool that searches the web for information. It is not available on Amazon Bedrock, and neither is `web_fetch`, the built-in tool that fetches content from a URL. Switching models does not help, since the limit belongs to the platform. There is a route for search, though: on Amazon Bedrock an agent can use AWS's Web Search Tool through Amazon Bedrock AgentCore Gateway. The developer can have the competitor-tracking agent find launch news through that AWS tool instead of `web_search`.